**Q: Our team maintains a few Zoom Rivet integrations. Any suggested way to keep track of which setups work together?**

The Rivet SDK skill in the partner-built Zoom plugin for Claude (GitHub repository anthropics/knowledge-work-plugins) recommends keeping a local compatibility table. It gives four dimensions for the table:

```
rivet_version x modules_used x auth_flows x receiver_type
```

In other words, the table crosses the Rivet version with the modules in use, the auth flows and the type of receiver. Several of the skill's findings touch these columns: it incorporated distinct auth patterns by module, and it notes that User OAuth behavior depends on the receiver choice, with `AwsLambdaReceiver` limitations needing explicit handling.